The `ant` CLI takes a customer's OAuth access token for Claude Platform Linked billing (beta) from `ANTHROPIC_AUTH_TOKEN`, which you set to the token for the command. Setting it isn't sufficient if an API key is also in the environment, so clear that first:

```bash
unset ANTHROPIC_API_KEY
```

With `ANTHROPIC_API_KEY` left in place, the CLI sends the key in place of the token, and Anthropic can bill you. An Anthropic SDK client that reads its token from `ANTHROPIC_AUTH_TOKEN` behaves the same way.